**Averages are nice, but I'd like to see which individual questions my re-ranking pipeline got wrong. Does the cookbook's RAG example keep that anywhere?**

Yes, in a CSV file. The Level 3 (re-ranking) evaluation in the Claude Cookbook's "Retrieval augmented generation" guide from July 2024 builds a pandas DataFrame in Python with one row per question. Each row holds the question, three retrieval scores (precision, recall and MRR, short for Mean Reciprocal Rank) and the end-to-end result for the final answer.

```python
df = pd.DataFrame(
    {
        "question": [item["question"] for item in eval_data],
        "retrieval_precision": precisions,
        "retrieval_recall": recalls,
        "retrieval_mrr": mrrs,
        "e2e_correct": e2e_results,
    }
)
df.to_csv("evaluation/csvs/evaluation_results_detailed_level_three.csv", index=False)
```

The retrieval lists come from the guide's `evaluate_retrieval` function, and `e2e_results` comes from `evaluate_end_to_end`.